**Are audit logs part of the Claude Compliance API?**

*Question:* My understanding has been that audit log events live apart from the Compliance API, so I can't get them through it. Still true?

*Answer:* That understanding is out of date. Audit log events are included in the Claude Compliance API, which gives your organization a full view across all of its Claude deployments. The same API also pulls activity feed events, chat data, and file content. For the list of events that audit logs record, see the Claude Help Center article "How to access audit logs." The Compliance API is available to Enterprise plan organizations and to Claude Platform customers in Claude chats; dedicated government deployments such as Claude for Government have a separate one.